Leila, a graduate student who maintains her lab's data pipeline, sits down to write instructions for her coding assistant and stalls. She doesn't know what belongs in them, and she suspects there is a schema she will get wrong.

There is no required format for CLAUDE.md, the file that gives Claude Code project-specific context. Anthropic's November 2025 guide says the file can document common bash commands, core utilities, code style guidelines, testing instructions, repository conventions, developer environment setup and project-specific warnings.

The guide does make a recommendation about style: keep the file concise and human-readable, and treat it like documentation that both humans and Claude need to understand quickly. Leila can write a short page with the commands that run the pipeline, how to test it, how to set up the environment, and a warning about its fragile steps. A new labmate could read the same page.